**Choosing isolation by what matters most**

For a Claude Code or Agent SDK agent where minimal overhead and low complexity come first, sandbox runtime fits: its overhead is very low and its secure defaults give good isolation. Where low overhead and medium complexity are acceptable, Docker containers fit, though their strength depends on setup. Excellent isolation, given correct setup, comes from two options. One is gVisor, at medium/high overhead and medium complexity. The other is a VM such as Firecracker or QEMU, at high overhead and medium/high complexity.